The network allowlist for running Claude Code under the HIPAA configuration, an organization setting on Claude Enterprise plans, follows a few rules. The required hosts, such as `api.anthropic.com` and `claude.ai`, must be allowed through both the proxy and the firewall, over HTTPS on port 443. Each entry should cover the whole host and not individual paths on it. Anthropic's list of required hosts may not be complete for browser sign-in, which can need more hosts.